`x-should-retry` and `retry-after` are the two response headers that shape retries in the Anthropic Go SDK, and each answers a different question. The first, set to `true` or `false`, decides whether to retry, and it outranks the HTTP status for most methods, such as `client.Messages.New()`. The second decides how long to wait between attempts; without it, the SDK applies a short exponential backoff. Some create methods, such as `client.Beta.Agents.New()`, have narrower rules and return errors outside their retry cases even when `x-should-retry` is `true`.